Luca is about to add a dozen tools to an MCP server for a hotel booking API. Each one will make an HTTP call, handle failures and format its results, and he is deciding how to organize the code before writing it.

The Node/TypeScript guide in the mcp-builder skill of Anthropic's anthropics/skills repository, which targets projects already on v1 of the TypeScript SDK, says an implementation "MUST prioritize composability and code reuse." It names five things to extract:

- reusable helper functions for operations used across multiple tools
- shared API clients for HTTP requests, in place of duplicated code
- error handling centralized in utility functions
- business logic in dedicated functions that can be composed
- shared markdown or JSON field selection and formatting

Its complete example follows this with two shared functions Luca can model his on: `makeApiRequest` for HTTP calls and `handleApiError` for turning errors into messages.